A teacher who changes a social studies lesson needs to know what it rests on, so the plan ends by naming 2–3 such parts, among them the central organizer or source-work structure, with one standard-based sentence of reasoning apiece. The `k12-lesson-plan-creation` skill (anthropics/k12-teacher-skills) titles this "If you adapt this lesson". Just before it stands the exit ticket: an answer to the supporting question that fits the time left in class rather than going home as an essay, made of a claim and one or two cited pieces of evidence, with 2–3 bullets of success criteria.